`ant @completion zsh` emits the zsh completion script of the `ant` CLI, the Claude API's terminal tool. To install it, redirect the output to a file named `_ant` under `${fpath[1]}`:

```bash
ant @completion zsh > "${fpath[1]}/_ant"
```

One more step follows, with two choices. Either restart the shell, or stay in it and run:

```bash
autoload -U compinit && compinit
```